The `effort` setting on the Claude API scales how many thinking and tool-use tokens a model spends without changing which model runs. In the ten-claim insurance eval of the Claude Cookbook cost optimization guide (August 9, 2026), lowering it on the guide's Opus model reduced cost per task from about $0.15 at high to about $0.137 at medium and about $0.12 at low. The pass rate stayed at 10/10 at all three levels, in both trials of each.